Instructions and tool changes lost to a summary get restored near the end of the history, directly behind the newest `user` turn. Nothing may be inserted as a system message between the summary and the turns kept after it, because that breaks their thinking. The vehicle is a `role: "system"` message, added on the first request that carries the `compaction` block and left in place afterward. This ordering applies to Claude API on-demand compaction, beta `compact-2026-09-04`.